An event-ticketing agent gets through a turn on Claude Opus 4.7 by stripping its `role: "system"` messages and folding them into the top-level system prompt. Then it saves that edited version, and the next request, back on the usual model, gets a 400 error.

The cause is preserved thinking's prefix check. On models with preserved thinking, such as Claude Opus 5.6 or Claude Sonnet 5.5, a thinking block is tied to everything before it: `system`, `tools`, and each earlier message. If any of those changes, the block fails the check and the request can be rejected.

The edits made for Opus 4.7, which rejects system messages, belong to that request alone. On returning to a model that accepts them, send the full stored history, system messages included, along with the original system prompt and the original tools.